The AI Fluency Framework, abbreviated as the 4Ds, describes human competencies for collaborating with AI. Claude Academy pairs it with the AI Capabilities and Limitations course, which describes the machine properties that those competencies respond to. The two are presented as one system, with human competencies on one side and machine properties on the other.